Containment decisions, remediation strategy, and customer engagement are where the human team focuses once an AI carries out in-depth analysis of every security signal. Each critical finding still goes to senior analysts, who review it and act on it, adding trust that automation by itself does not offer. A Claude customer case study describes this division of work at eSentire, whose Atlas platform uses Claude for threat investigations.